`x-should-retry: true` together with status `503` is a response that Remove Plugin Installation Setting can give in the Plugins API for Claude Enterprise organizations. It can occur when several installation-setting writes arrive for the same Plugin at once, and it means the server answered without applying the request. The client should wait a second or two and send the removal again. If the repeated request returns `404`, the setting is already gone.